A hotel group's concierge chat runs on Claude Fable 5, and the team lead wants an honest estimate for adopting Claude Fable 5.2. The rename is one line of Python:

```python
model = "claude-fable-5"  # Before
model = "claude-fable-5-2"  # After
```

The Messages API surface, tokenizer, context window, output limits and always-on adaptive thinking all match, so those parts need no time. The estimate should cover breaking changes such as these:

- Forced `tool_choice` (`any` or `tool`) returns a 400 error.
- Editing `system`, `tools` or earlier messages invalidates `thinking` blocks, and sending them back returns a 400 error.
- Claude Fable 5 can't read the thinking blocks that Claude Fable 5.2 produces.
- The computer use tool type `computer_20251124` returns a 400 error everywhere except Amazon Bedrock.